**Could someone show me the actual Python for restoring a fixed thinking budget on Claude Sonnet 4.6? We currently send `thinking={"type": "adaptive"}`.**

Swap that argument for the extended thinking form, with type `"enabled"` and a `budget_tokens` value:

```python
client = anthropic.Anthropic()

response = client.messages.create(
    model="claude-sonnet-4-6",
    max_tokens=16000,
    thinking={"type": "enabled", "budget_tokens": 10000},
    messages=[{"role": "user", "content": "Is 391 a prime number?"}],
)
```

The same `thinking` value works on Claude Opus 4.6. Apply the change between turns, and expect the next request to miss the prompt cache. On both models this setting works but is deprecated. Don't send it to a Claude 4.7 or later model, which returns a 400 error for `"enabled"`.